Passing every soundness check does not mean that a Claude API eval can be left alone. Its judge can drift, its items can saturate, production can reveal failure modes that it lacks, and some labels may be open to reasonable disagreement. For these reasons even a clean audit can suggest two ongoing habits: a periodic strong-model review for disputable labels, and upkeep of the eval as a living suite.